About one event per minute per participant is the rate an endpoint can expect, and 7 days is how long the data stays retained through the Webhook Logs API. Delivery happens by webhook events. These figures describe data delivery for Zoom's Quality of Service Subscription, or QSS, as given by the partner-built Zoom plugin for Claude in Anthropic's knowledge-work-plugins repository on GitHub.